**`props.get("event") or "Unknown"` in the Python MCP weather server**

`props.get("event") or "Unknown"` is how the `get_alerts` tool in the Python Model Context Protocol (MCP) weather tutorial (SDK 2.4.0 or higher) supplies a fallback for an alert field. Here `props` is the `"properties"` dictionary of one alert. The tool uses `or` instead of a `dict.get` default because the National Weather Service API sends these fields as explicit nulls and does not omit them, and a `get` default covers only a missing key.

```python
Alert(
    event=props.get("event") or "Unknown",
    area=props.get("areaDesc") or "Unknown",
    severity=props.get("severity") or "Unknown",
    description=props.get("description") or "No description available",
    instructions=props.get("instruction") or "No specific instructions provided",
)
```